**Q: One of my delegated agents seems stuck. Is interrupting the whole session my only option, or can I get at that agent by itself?**

You can work with that agent separately. In multiagent orchestration for Claude Managed Agents (beta, header `managed-agents-2026-04-01`), every agent runs in a session thread, and each thread carries an event stream of its own. You can list the session's threads, read the events of the one you're worried about, and then interrupt it or archive it. Tool permissions can be handled across threads as well. Keep in mind that a subagent's thread remains available until you archive it, which is what lets the delegating agent send that subagent follow-up messages.